**Isn't resending the conversation history enough to carry everything across a pause, including the CSV Claude generated?**

The history isn't the piece that keeps the files; the container ID is. When a Claude Messages API response stops with `pause_turn` (the server-side tool loop reached its iteration limit) and includes a `container`, send that container's ID back in the continuation request so the turn keeps its files. The mechanism is the code execution tool's container reuse.

The ID goes alongside the usual pieces: earlier messages, the paused `content` unchanged as an `assistant` message, the same `tools`, and no user message after it. With the Resumable Messages beta enabled, a paused response is continued with its resumption token.